Reading an API response, a school district's administrator, Rashad Estrada, sees a spending cap with no number in it and wonders whether that teacher can now spend without bound. Not necessarily. In the Claude API, a `spend_limit` object is a cap on metered spend for one `scope` and one `period`. It has an ID of the form `spl_...`, and its `amount` is in the minor unit of the organization's billing `currency`, so `"50000"` is $500.00 in USD.

An `amount` of `null` means only that no numeric cap is configured at that scope. To learn whether a limit still applies to the teacher, Rashad checks the effective report, `GET /spend_limits/effective`, which reports effective limits per member.